The dispatcher manages sandboxes in self-hosted Claude Managed Agents, and it is the first component stopped in a Kubernetes redeploy of an old release. For every environment, with that environment's namespace after `-n`:

```bash
kubectl -n cma scale deployment cma-dispatcher --replicas=0
kubectl -n cma wait --for=delete pod -l anthropic.com/role=dispatcher \
  --field-selector=status.phase=Running --timeout=2m
kubectl -n cma delete pod -l anthropic.com/role=sandbox
```

The servers follow. `$server` holds the name of the Deployment labeled `anthropic.com/role=server`:

```bash
kubectl -n cma-server scale deployment/$server --replicas=0
```